Mei manages IT for a firm with accountants who have never opened a terminal and engineers who use the AWS CLI daily. She must decide how each will log in to the desktop Claude app.

Claude Desktop on 3P (Claude Desktop with a third-party inference provider) offers four ways to authenticate to Claude Platform on AWS:

- **AWS sign-in**: people sign in as themselves without AWS tools on the device; Mei supplies IAM Identity Center details. This suits the accountants.
- **AWS profile**: for developers already using the AWS CLI; each device needs a named profile.
- **API key**: for trying the connection. The configuration holds one long-lived key shared by everyone, so requests can't be tied to individuals.
- **Helper script**: for when a key can't be stored in the configuration; a script on each device prints the key.